**`low` and `medium` effort with number-only replies**

At `low` or `medium` effort, Claude Opus 5.6 occasionally skips steps and miscalculates when asked for only a number. Applications that depend on such answers can add this to the system prompt:

```text
Before you give a number, work the calculation out step by step, in your thinking or with a tool, even when the user asks for the number only.
```

Anthropic's testing showed a significant drop in errors and a very small increase in output tokens.